Letting a model newer than Claude 5.5 serve as the fallback for a structured outputs request requires naming it. Consider a call to Claude Sonnet 4.6 that includes an output schema. If server-side fallback is left at `fallbacks: "default"`, the call will not be moved to a model later than Claude 5.5. The same holds for Claude Mythos Preview and all models versioned 5.5 or lower. The mechanism that does permit the move is an explicit `fallbacks` entry containing the later model's name.